**Q: I'm new to this. Where does Claude look for background when it builds an escalation with Anthropic's customer-support plugin?**

The plugin's customer-escalation skill tells Claude to pull relevant information from the sources available to it. Three of them are the support platform (related tickets, the timeline of communications, previous troubleshooting), chat (internal discussions of the issue and similar reports from other customers), and the knowledge base (known issues, workarounds, relevant documentation).

Two more are marked "if connected." The CRM, or customer relationship management system, supplies account details, key contacts and previous escalations. The project tracker supplies related bug reports or feature requests and engineering status. The skill names these sources with placeholders such as `~~CRM` and points to CONNECTORS.md for checking which tools are connected.